A city library's assistant has grown to dozens of tools, covering room bookings, interlibrary loans, fines and rarely used jobs like microfilm requests. The developer wants the obscure ones kept out of the opening prompt, and she has been guessing from keywords which definitions to send.

The Claude beta Messages API offers `defer_loading`, an optional boolean on a custom tool. When it is `true`, the tool is not included in the initial system prompt. It is loaded only when tool search returns it via a `tool_reference`, which is a pointer to the tool.

```json
{
  "name": "request_microfilm",
  "description": "Requests a microfilm reel from storage.",
  "input_schema": {"type": "object"},
  "defer_loading": true
}
```

The condition matters for her design: a deferred tool depends on tool search to surface it. She sets the flag on the microfilm tool and leaves it off the everyday booking tool.